**Administrator briefing: managed settings and OpenTelemetry in Claude Code 2.1.359**

Administrators who configure Claude Code centrally, or who collect its OpenTelemetry data, should know three changes from version 2.1.359, released January 5, 2027.

The one marked breaking involved `allowManagedPermissionRulesOnly`. Its reach widened to the sandbox, and HTTP hooks were included in that reach. If a sandboxed command or an HTTP hook needs a site, list the site in `sandbox.network.allowedDomains`. If a command needs to write to a folder, list the folder in `sandbox.filesystem.allowWrite`.

The second change can show up as missing telemetry. A collector is the endpoint that receives OpenTelemetry data. When server-managed settings are the only place that names the collector, most sessions on a Free, Pro or Max plan stopped exporting to it. The word "most" matters: the change didn't cover every session on those plans.

The third change altered the content of the data. API errors reported through OpenTelemetry sometimes quote the conversation, and 2.1.359 began leaving that quoted text out. It remains only when your settings record prompts, replies and tool content.

When a dashboard looks different after the update, these checks separate the two telemetry causes. Absent sessions point to the plan and to where the collector is named. Errors that lack quoted conversation text point to whether your settings record prompts, replies and tool content.